**Stray taps on a sensitive touchpad**

A student's laptop touchpad registers accidental clicks, and each one expands something or moves the cursor in Claude Code's fullscreen rendering, a research preview. She still wants to scroll with the touchpad. One variable fits:

```bash
CLAUDE_CODE_DISABLE_MOUSE_CLICKS=1 claude
```

It turns off click, drag and hover handling. The wheel and touchpad keep scrolling the conversation, and left clicks do nothing inside Claude Code. Because the mouse is still captured, native click-and-drag selection still needs her terminal's key, such as `Option` in iTerm2 or `Shift` in most terminals. Right-click and middle-click paste keep working on terminals that support them.

She should leave `CLAUDE_CODE_DISABLE_MOUSE` unset. It takes precedence when both variables are set, and it removes wheel scrolling.